Parallel Claude Code sessions, each a full instance on its own task in its own Git worktree, change what an engineer does all day. Traditionally an engineer works one task at a time and spends a significant part of the day or week on builds, tests and reviews. With several sessions running, the job becomes steering and reviewing all of them. It shifts toward orchestrating and, eventually, toward building and monitoring loops.